The compiler rejects a line in a fleet-maintenance scheduler: its developer tried to assign a plain id string so that Claude's code would run where the previous request left its files, and now wonders whether the beta client is required.

No beta namespace is involved. In the Anthropic Go SDK, the `Container` field of `anthropic.MessageNewParams` has the union type `anthropic.MessageCreateParamsContainerUnion`, so the value has to be wrapped in one of two variants. `OfString` passes back a container id when no Agent Skills are in use. `OfContainers` loads skills and, on later requests, also carries the container's `ID`. Both variants are non-beta and work on `client.Messages.New`.

```go
// No skills: reuse a container by id
byID := anthropic.MessageCreateParamsContainerUnion{OfString: anthropic.String(id)}

// With skills (skills is a []anthropic.SkillParams)
withSkills := anthropic.MessageCreateParamsContainerUnion{
    OfContainers: &anthropic.ContainerParams{Skills: skills},
}
```

The scheduler uses no skills, so `byID` is the value to set as `Container`.